**The four kinds of delivered message in a Compliance API remote session transcript**

The Compliance API endpoint `GET /v1/compliance/apps/sessions/remote/{claude_remote_session_id}/messages` returns one remote session's transcript. Some entries in it are messages that the session received outside its own turns. The `delivery` field describes how such a message arrived. It is either null or an object whose `type` takes one of four values.

A `poll_event` (the PollEvent object) is an event delivered to the session, such as another person's Slack message or a wake-up. It has five fields: `type`, `authority`, `event_kind`, `sender` and `sent_at`. The `authority` field records how the session treats the event, not who sent it, and is `human_other`, `human_principal`, `peer_agent`, `world_event` or null. The `event_kind` field is a string or null and names the kind of event, for example `slack_message`.

A `session_notice` (SessionNotice) is a notice from another remote session or from the server. Its `notice_class` gives the kind of notice, for example `session_message`. Its `sender_session_id` holds the identifier of the sending remote session, which starts with `cse_`. That field is null when the server recorded no sender or when the recorded sender is not a session identifier.

A `queued_notification` (QueuedNotification) is a notification placed in the session's notification queue, such as a pull-request comment. It appears whether or not the session has read it. The `origin` field says where it came from, for example `github_webhook`, and `queued_at` gives the queue time in RFC 3339 format, or null when the server recorded no time.

The fourth type, `unknown`, marks a message delivered in a way that this version of the API does not describe yet. More types may be added, and a client should treat any `type` that it does not recognize as `unknown`.